Two copies of Anneli's inventory widget in Claude came back from her server with the same timestamp, and she needs a rule that always names one of them the newer.

The MCP App supersession election defines an order with tie-breakers. Instances are compared first by `createdAt`, the server time stored as `orderKey`. Ties go to `seq`, the server's counter, and any remaining tie goes to the instance ID so the outcome is deterministic. At each step the greater value counts as younger. In TypeScript:

```ts
function isYounger(other: { orderKey: number; seq?: number; instanceId: string }) {
  if (other.orderKey !== orderKey) return other.orderKey > orderKey!;
  if (other.seq != null && seq != null && other.seq !== seq) return other.seq > seq;
  return String(other.instanceId) > String(instanceId);
}
```

The `seq` step is used only when both instances have a `seq` and the values differ. Otherwise the comparison falls through to the IDs.